**The reasoning behind Canto's north star**

Wain Kellum, CEO of the digital asset management company Canto, laid out a goal for the company's use of agents on Claude in Anthropic's "Voice of the CEO" interview. He stated it this way: "That's the north star: an agentic operating model that gives customers an extraordinary experience and generates more than enough to fund what we build next." The sentence has a financial part and a customer part, and his other answers fill in both.

The financial part rests on a claim about what has become achievable. Kellum observed that companies need to become more profitable as they scale and that most have managed this over the decades. His argument was that a company can now reach a level of profitability at scale that did not previously seem realistic while continuing to invest heavily in product innovation. He said this holds especially as agents get smarter and more autonomous.

The customer part involves a change in what Canto sells. At the time of the interview, thousands of organizations used Canto's software to get things done. Kellum said the company was moving toward software that customers simply tell what they want, and in which many tasks are completed without anyone ever asking. He described the internal and external changes as simultaneous, with Canto rebuilding how it operates while rewriting what it sells.

Kellum was also explicit about which part takes priority. The customer experience, he said, matters more than efficiency.